Priya runs operations at a small logistics firm. Months ago she bookmarked a GitHub folder holding an app that connects her team's chat workspace to a hosted AI agent, and when she returns to it she finds only a short notice where the code used to be.

The app she wants is the Slack × Claude Managed Agents example. Claude Managed Agents is Anthropic's hosted runtime for stateful, tool-using agents. The example used to sit in the `anthropics/claude-cookbooks` repository, in `managed_agents/slack`, and it has since moved to the Claude Quickstarts repository, `anthropics/claude-quickstarts`, under `managed-agents/slack`. The old folder name has an underscore and the new one has a hyphen.

Priya can update her bookmark to this address:

```
https://github.com/anthropics/claude-quickstarts/tree/main/managed-agents/slack
```